A hiking assistant renders Claude's replies piece by piece, and blank gaps appear in answers that involved a web lookup. The designer would like a "Searched for…" label at exactly those points. With Claude for Foundation Models, the beta Swift package for Apple's Foundation Models framework on the OS 27 betas, each server tool call (web search, web fetch or code execution, run by Anthropic) appears in a `Transcript.Response` entry as an empty text segment.

Passing a segment to the entry's `claudeServerToolActivity(for:)` method identifies it. The method returns a `ClaudeServerToolActivity` when the segment is a server tool call and `nil` otherwise.

```swift
for case .response(let entry) in session.transcript {
  for segment in entry.segments {
    if let activity = entry.claudeServerToolActivity(for: segment) {
      if case .webSearch(let search) = activity.content { print("Searched for \(search.query)") }
    } else if case .text(let text) = segment {
      print(text.content)
    }
  }
}
```

The loop prints labels and ordinary text in their original order.